Pre-populating plugins in a build-time seed directory doesn't exempt them from Claude Code marketplace policy. A seed marketplace keeps a recorded source, and both the allowlist (`strictKnownMarketplaces`) and the blocklist (`blockedMarketplaces`) check it, which means the source used for the build has to be allowed. That source and its `ref` should also be the declared ones whenever user or managed settings list the same marketplace name in `extraKnownMarketplaces`.